**`--tail=-1 > incident.log` and its Compose equivalent**

These commands save logs of self-hosted Claude Managed Agents so that you can check for misuse of the publicly known sample server API key. Run the one for your platform before the restart, which erases the logs.

```bash
# Kubernetes
kubectl -n cma-server logs -l anthropic.com/role=server --prefix --tail=-1 > incident.log
# Docker Compose
docker compose logs --no-color > incident.log
```

Beyond the logs, revoke any environment key that you don't recognize, and check agents and vault credentials for changes.